**`defaultToNo` and `suppressAlwaysAllowRule`**

`defaultToNo` and `suppressAlwaysAllowRule` are optional hints that version 0.3.268 of the TypeScript Claude Agent SDK added to the options of the `canUseTool` permission callback. `defaultToNo` means that the permission prompt should open on its decline option. `suppressAlwaysAllowRule` means that the prompt should offer no persistent "always allow" choice.